A team member on Claude for Work may wonder whether GPS, Wifi or Bluetooth is used to pinpoint where they are. At present the answer is no: location inferred in those ways is precise location data, which Anthropic is not currently collecting from users. What Claude may use for a feature such as web search is a city or region determined from the IP address.